Anthropic's published tradeoff curves, found on the Cost Optimization page, are the basis for sizing savings from a different effort level or a different Claude model. The curves are applied to the biggest concentrations of spend in the workload. The result, the effort/model ceiling, is carried as a range and never as a single figure. The reason is that these levers exchange cost for intelligence, and the quality cost to a particular Claude API application stays unknown until its eval runs.